Comic pages scanned at two resolutions serve as test inputs for a Claude speech-bubble translator. In the finished hillclimb eval report, the 900 KB scans show up as pictures, but the 6 MB scans appear only as something to click. The developer suspects broken paths.

The cause is file size. In the hillclimb state schema (v2), an attachment's `ref` can be a path relative to the flow root. When the report is built, a path under 2 MB is inlined as a `data:` URI, so the file's content becomes part of `report.html`. A larger file is not inlined and appears as a download chip.

If reviewers need to see each comic page beside the transcript, the developer can export copies under 2 MB, point `ref` at them in `state.json`, and rebuild the report.